Prompt-based hooks are the plugin hook type that Anthropic's create-cowork-plugin component schemas (anthropics/knowledge-work-plugins) recommend for complex logic. Such a hook has a `type` of `prompt`, a `prompt` string and a `timeout`, and the example prompt includes `$TOOL_INPUT`. The supported events are Stop, SubagentStop, UserPromptSubmit and PreToolUse.

```json
{
  "type": "prompt",
  "prompt": "Evaluate whether this file write follows project conventions: $TOOL_INPUT",
  "timeout": 30
}
```